**Reading a new federation rule's conditions and service account**

To see which JWTs a just-created Claude API federation rule applies to, read four fields in the response: `audience`, `claims`, `condition` and `subject_prefix`. All populated ones must pass, and they sit in the `match` object. To see which identity minted tokens act as, check `type` first and then read `service_account_id` and `service_account_name`, the account's display name at read time. Those three fields form the `target` object that Create Federation Rule (`POST /v1/organizations/federation_rules`) returns.